**Setting up the Cloudinary plugin for Claude**

The Cloudinary plugin for Claude needs to be connected to a Cloudinary account after it is installed. The user makes that connection by authorizing via OAuth. One exception applies: the Mediaflows server, which covers automated media workflows, requires manual API key setup. After connecting the account, the user can ask Claude to carry out media tasks such as uploading an image.